In "How to scale agentic coding across your engineering organization," Anthropic advises showing an agentic coding tool such as Claude Code what success looks like through concrete examples. Two sample prompts illustrate the habit: "Follow this existing API pattern [paste code]" and "Use this coding style [share guide]." In each, the developer attaches real material, either code or a style guide. Anthropic says this provides clearer direction than abstract requirements.